Update Session Resource (Managed Agents beta) on Claude Platform on AWS uses the regional host `aws-external-anthropic.$AWS_REGION.api.aws`. The example curl request is signed with SigV4 and AWS credentials, and it adds a session token header and a workspace ID header. Token rotation currently applies only to `github_repository` resources.

```bash
curl https://aws-external-anthropic.$AWS_REGION.api.aws/v1/sessions/$SESSION_ID/resources/$RESOURCE_ID \
    -H 'Content-Type: application/json' \
    -H 'anthropic-version: 2026-10-21' \
    -H 'anthropic-beta: managed-agents-2026-04-01' \
    --aws-sigv4 "aws:amz:$AWS_REGION:aws-external-anthropic" \
    --user "$AWS_ACCESS_KEY_ID:$AWS_SECRET_ACCESS_KEY" \
    -H "x-amz-security-token: $AWS_SESSION_TOKEN" \
    -H "anthropic-workspace-id: $ANTHROPIC_AWS_WORKSPACE_ID" \
    -d '{
          "authorization_token": "ghp_exampletoken"
        }'
```